Show notes for a podcast network live in plain text files that Claude edits on request. Whenever an edit fails, the developer's Python handler raises an exception and the conversation ends, so Claude never hears what went wrong.

The network uses Claude Platform's text editor tool (`str_replace_based_edit_tool`, type `text_editor_20250728` for Claude 4 and later models) with `claude-opus-5-6`. The tool is client-side: Claude requests a command in a `tool_use` block, and the application runs it. A failed command is reported the same way as a successful one, in a `user` message holding a `tool_result` block. The block repeats the call's ID as `tool_use_id`, puts the error message in `content`, and adds `"is_error": true`:

```python
error_message = {
    "role": "user",
    "content": [
        {
            "type": "tool_result",
            "tool_use_id": "toolu_01A09q90qw90lq917835lq9",
            "content": "Error: File not found",
            "is_error": True,
        }
    ],
}
```

This message goes into `messages` on the next Messages API request.